The reg-gap-analysis skill, part of the ai-governance-legal plugin in Anthropic's claude-for-legal repository, compares a new AI regulation or guidance with a team's current governance posture and produces a gap list with a remediation plan. One of its inputs comes from the aia-generation skill. AI impact assessments (AIAs) flag the regulatory obligations that attach to specific systems, and those flagged obligations feed into the gap analysis when a regulation is new or when coverage is uncertain.